Reviewing benchmark results, a hospital data scientist sees that a clot from 2018 was labelled simply as present. He suspects a bug, since the extraction had clearly marked it as a past event.

This is expected in the clinical-note-extract skill from Anthropic's anthropics/healthcare repository. The skill records `temporality` as `current`, `historical` or `hypothetical`, alongside `presence` and `experiencer`. When it projects those axes onto the i2b2 2010 assertion classes for benchmark scoring, `historical` has no i2b2 class. A historical finding instead projects to `present`, `absent` or `possible` according to the other axes. "History of DVT in 2018." is `present`, `historical`, `patient`, so its projected label is `present`. A past finding of the patient's that was negated would project to `absent`, and a hedged one to `possible`.